**Q: k12-lesson-differentiation: artifact path or Word path, how is it chosen?**

Claude decides by checking its tools. Anthropic's k12-lesson-differentiation skill has Claude check whether its artifact tool can create an artifact from a published type and, if so, look at the type list. Claude takes the first case that applies and reads the matching instruction file:

| What Claude has | File to read |
|---|---|
| **Design** is in the type list | `rendering/claude-artifact.md` |
| Design isn't listed, or there is no such tool | `rendering/docx.md` |

On both paths, all four documents (the teacher plan and three tier documents) are made in the same turn from the common baseline file, `differentiation.json`.